Grace, a junior IT administrator at a media agency, has been asked to push Claude Code policy through the company's device management tool. She is staring at an empty profile editor and about to guess at the structure.

She can begin from a template instead. Starter templates for deploying Claude Code managed settings are in the MDM examples repository:

https://github.com/anthropics/claude-code/tree/main/examples/mdm

The templates cover four tools: Jamf, Iru, Intune, and Group Policy. They serve the MDM or OS-level delivery mechanism, in which policy reaches the device as a macOS configuration profile or a Windows `HKLM` registry value.

Grace picks the template for the tool her agency uses and adapts it to the keys her organization has decided to enforce. Once deployed, Claude Code reads the policy at startup and checks for changes every 30 minutes.